The records in `day_records.json`, one per production day, come from `pulse_compute.py`, the compute engine of the morning-plant-pulse skill in Anthropic's Claude for Manufacturing plugin. The skill tells Claude to store them as they are. One addition is allowed: where Claude has traced commitment impact, it adds that to the day's `exceptions`. Nothing else in a record is to be changed.